**Q: Best way to get a slide deck into Claude via the API?**

Download the deck as a PDF and provide that PDF directly to Claude. The Claude Cookbook recipe "Working with charts, graphs, and slide decks" (March 3, 2024) names this as the best route for a typical deck. In Python, base64-encode the file and send it in a `document` block with your question:

```python
import base64

with open("deck.pdf", "rb") as pdf_file:
    base64_string = base64.b64encode(pdf_file.read()).decode("utf-8")

content = [
    {
        "type": "document",
        "source": {"type": "base64", "media_type": "application/pdf", "data": base64_string},
    },
    {"type": "text", "text": "What was y/y revenue growth for fiscal year 2023?"},
]
messages = [{"role": "user", "content": content}]
```

Claude's PDF support processes both the text and the visual elements. The recipe states a limit of 100 pages in total across all documents in a request.